**Three addresses to collect before an egress test**

Gather three addresses before testing the egress rule on a self-hosted Claude Code runner. From a different machine, find the IP address of the Anthropic API. Next, note the resolver: the DNS service in a cluster, or the VM's upstream resolver. Finally, pick an internal host that sessions call, and record its IPv4 address with its port. In `egress-check.sh`, the egress check script for the self-hosted Agent Proxy (public beta), those three go into `API_IP`, `DNS_IP`, and `UPSTREAM`, in that order.